The Linked platforms page, at platform.claude.com/keys/linked-platforms, is where a customer can unlink your app from their Claude organization. In Linked billing, part of the Claude Platform OAuth beta, the customer may do so at any time. Anthropic doesn't tell you when it happens, so your product has to decide for itself when to check whether each customer is still linked.